**Q: I called my MCP server "linear" in my Claude Managed Agents agent. Should the vault credential carry the same name so the two get paired?**

The name plays no part in that pairing; the URL does. A vault is the store that holds your OAuth credentials for MCP (Model Context Protocol) servers, and each credential in it is tied to a single MCP server URL. Anthropic matches credentials to the servers declared on the agent by that URL, so a credential for `https://mcp.linear.app/mcp` serves the server declared with that `url`. The `name` exists for `mcp_toolset.mcp_server_name` to reference.

The vault itself gets attached in the request that creates the session:

```json
{
  "agent": "agent_abc123",
  "environment_id": "env_abc123",
  "vault_ids": ["vlt_abc123"]
}
```